To work out when a member started or withdrew from a Claude Academy course, an eligible Claude Enterprise organization can look at when that member's enrollment record last changed, which can indicate either event. Every record carries this last-changed information when it is read through the Admin API's enrollments endpoint, `GET /v1/organizations/academy/enrollments`.